**Picking a backup model for Claude Sonnet 5.5 conversations**

If a backup model should see the reasoning that Claude Sonnet 5.5 already produced, the choices are Claude Sonnet 5.6, Claude Opus 5.6, Claude Opus 5.5, Claude Mythos 5.2 and Claude Fable 5.2. No other model, apart from Claude Sonnet 5.5, reads its `thinking` blocks. The predecessor Claude Sonnet 5 looks like a natural backup, but a server-side fallback to it runs without those blocks. The Claude API returns 200 in that case rather than an error, and the drop is labeled `model_binding_mismatch`.